An IT support technician at a logistics firm got a question from a dispatcher: how does Claude know which email tools it has available? The technician needed a clear explanation of where Claude's list of mail tools comes from.

According to the Spark plugin's listing in the Claude marketplace, the tools are discovered dynamically when Spark Desktop is running, and the listing says this means Claude always sees what is actually available. Spark Desktop is the Spark application on the user's macOS or Windows computer. The practical answer for the dispatcher is that the tool list is tied to Spark Desktop being open, so the technician's first check when Claude needs to reach email is whether the application is running.